**Q: I'm curious how Anthropic's own teams handle this. Do they just let Claude run everything? We're deciding how far to go with Claude Tag.**

A: They don't hand over everything. Teams at Anthropic follow three practices: they delegate work to Claude in bounded ways, they keep human judgment for the calls that need it, and they improve the system as Claude learns what works. The same pattern applies to Claude Tag. State what Claude owns, name the decisions that must come back to a person, and correct Claude as it goes so that the setup improves. Claude handles the routine cases while you review the decisions that matter.